**Q:** My understanding is that Sourcegraph's Cody only looks at whatever snippet I hand it. Is that how it works?

**A:** No. According to Anthropic's case study on Sourcegraph, the Cody AI coding assistant analyzes the entire codebase, so its context-aware chat and other tools take the full project scope into account rather than relying on isolated code snippets. Beyang Liu, Sourcegraph's Chief Technology Officer and cofounder, said that Cody "accelerates the inner loop of software development." He listed inline completions, codebase-aware chat, inline editing, and "tools that alleviate some of the day-to-day burdens that developers experience," and said these accelerate the pace at which developers are able to write code.